**Q: Does `duration_ms` in a Claude Code `PostToolUseFailure` payload include the time I spent looking at the permission prompt?**

No. In the input to a `PostToolUseFailure` hook, the event that runs when a tool fails after it starts executing, `duration_ms` is the tool's execution time in milliseconds. Time spent in permission prompts is left out, and so is time spent in `PreToolUse` hooks, which run before the tool call.

A value such as `"duration_ms": 4187` on a failed `npm test` call means the tool executed for about 4.2 seconds, however long you took to approve it. The field is optional, so check that it's present before you log it or do arithmetic on it.